**Polling in Python until a turn's outputs are stored**

A developer building a meeting-minutes service wants her Python job to pause until the agent's documents are stored on the self-hosted Claude Managed Agents server. She can't find a matching event class in the SDK.

The event is `session.files_synced`, in preview, and the SDK has no type for it, so she compares the string. After the turn ends, the job requests the newest event of two types until the answer is the sync event and no longer the last tool result:

```python
import os, time
from anthropic import Anthropic

client = Anthropic()
session_id = os.environ["SESSION_ID"]
betas = ["managed-agents-2026-04-01", "self-hosted-files-2026-12-09"]
event_types: list = ["user.tool_result", "session.files_synced"]

for _ in range(60):
    events = client.beta.sessions.events.list(
        session_id, types=event_types, order="desc", limit=1, betas=betas
    )
    if events.data and events.data[0].type == "session.files_synced":
        break
    time.sleep(5)
```

The client must point at her server. The loop ends after about 5 minutes, which covers turns that changed no outputs and so produce no event.